A parking-permit app's admin panel has a "revoke" button that sends a request to take an engineer out of a Claude workspace and turns green immediately, whatever the response was. With the Admin API, a failed request to remove access leaves that access in place, so the green button can be wrong. Each removal has to be checked for success before it is reported as done. One check in the Python SDK is to list the workspace's members afterward:

```python
client = anthropic.Anthropic()
workspace = "wrkspc_01JwQvzr7rXLA5AGx3HKfFUJ"
user = "user_01WxYzAbCdEfGhJkMnPqRsTu"

client.organization.workspaces.members.remove(user, workspace_id=workspace)

members = client.organization.workspaces.members.list(workspace, limit=10)
if any(m.user_id == user for m in members):
    raise RuntimeError("still a workspace member")
```

In a Claude Console organization, run this with an `org:admin` access token in `ANTHROPIC_AUTH_TOKEN`. Unset `ANTHROPIC_API_KEY`, because the SDK sends the API key when both are set.